Edge-case examples improve Claude's routing of support tickets, according to an answer judged correct in the Claude Cookbook's retrieval augmented generation (RAG) guide (July 2, 2024). The answer, generated by Claude 3 Haiku and graded by Claude 3.5 Sonnet, named four kinds of edge case to illustrate: implicit requests, emotional prioritization, intent versus routing, and issue prioritization. The reference answer made the same core point with less detail.